**Tracing a rejection after an SDK schema was added**

A Ruby application that already asks Claude to cite its material starts failing with status 400 once this argument joins its `messages.create()` call:

```ruby
output_config: { format: ContactInfo }
```

Here `ContactInfo` is a class extending `Anthropic::BaseModel`, and the argument requests JSON outputs. Cited answers need text and citation blocks mixed together, a layout that clashes with strict JSON schema constraints. The Claude API therefore returns the 400 whenever citations are enabled together with `output_config.format`.